"Can the server's heartbeat take a different route to the database than everything else?" A developer running a greenhouse-climate agent asks this after the network team offers a second path to the same PostgreSQL database.

It can. A self-hosted Claude Managed Agents server has upkeep connections of its own, and the heartbeat is one example. Their connection string comes from `store.control_database_url`, whose environment variable is `CMA_STORE__CONTROL_DATABASE_URL`. Putting the second path's string there moves the upkeep connections onto it, while `store.database_url` stays as it is.

Nothing forces the split. When the setting is unset, the upkeep connections use the value of `store.database_url`, which is what the greenhouse servers have done so far. The setting applies only with `store.backend: postgres`, and it doesn't cover the notification listener or the `migrate` command, which have `store.listen_database_url` and `store.migrate_database_url`.